**Recognizing that Claude is waiting on a tool result**

After a Claude Messages API request that includes tools, the application has to tell whether Claude wants something run. A response that asks for a tool carries a content block of type `tool_use`, which names the tool (`name`), identifies this particular call uniquely (`id`) and supplies structured arguments (`input`). At the response level, the signal is a `stop_reason` equal to `"tool_use"`. In the Anthropic Python SDK, given a `response` from `client.messages.create`:

```python
if response.stop_reason == "tool_use":
    print("Claude is waiting for a tool result")
```